REVIEW.md in anthropics/anthropic-sdk-java has a "Don't report these" list. Reviewers do not report a missing runtime check of an API response, a missing runtime type check of input the caller's types cover, or missing client-side validation, and they do not suggest one as an idiom or for robustness. The exceptions are a value that decides a security or permission question and reading into an error body that may not be an object, where that read would otherwise throw, though the fields read pass through as-is. Also unreported is what an application can do to its own process, credentials or telemetry.